"Not eligible" is the answer for both HIPAA and zero data retention (ZDR) when a request goes to `/v1/sessions`, `/v1/agents`, or `/v1/environments`. The two answers differ in one respect. ZDR has an exception for self-hosted Managed Agents under Legacy ZDR, while the HIPAA status holds for all sub-features alike. Those endpoints belong to Claude Managed Agents (beta), and session threads, the separate threads in which the agents of a multiagent session work, fall under the same terms.